**A checkpoint has two signature lines and I have several keys. How do I know which key goes with which line?**

The line tells you. In an Access Transparency transparency log checkpoint (beta, Compliance API), base64-decode the value at the end of a signature line. Its first 4 bytes are the signing key's `key_hash`; find the entry with that `key_hash` in the verifier key set from `GET /v1/compliance/transparency_log/keys`. Everything after those 4 bytes is the signature to check with that key. Two kinds of line should be ignored: one whose name is not your origin (`axt.anthropic.com/<organization UUID>`), and one whose key hash you do not hold.